`invention-intake`, the skill for screening invention disclosures in Anthropic's ip-legal plugin (repository anthropics/claude-for-legal), spells out what a patentability opinion would take. In the skill's words, such an opinion "requires a prior-art search, full claim construction, and the judgment of a registered patent attorney or agent." The skill presents its own first-pass screen as something short of that, since it neither searches prior art nor constructs claims.